**Compacting in your own code without prefix check failures**

The Claude API's prefix check fails a thinking block when anything ahead of it has changed, so a request that contains no old thinking blocks gives it nothing to fail. An application on Claude Fable 5.1 can use this when it writes its own summary. Discard every prior turn, and send just two things as the history: a single message summarizing the conversation and the user's new turn. Claude Fable 5.1 does its thinking anew from that shorter input. This full replacement is one approach to client-side compaction.